**Q: Rewind warning says it skipped files but doesn't list them all. How do I get the full list?**

Use Claude Code's debug log. When the `Restored the code, but skipped N files` warning from a `/rewind` code restore leaves out some paths, turn on debug logging before you restore again:

```text
/debug
```

Then run the `/rewind` restore once more and look for each skipped path in the debug log at:

```text
~/.claude/debug/<session-id>.txt
```

The order matters: logging goes on first, and the restore comes second. The warning text itself points in the same direction, ending with the suggestion to run with `--debug` for the paths.